An organization on the Build usage tier has a monthly spend cap of $1,000 USD on the Claude API, but it may want to stop spending at a lower figure. It can choose any amount that does not exceed that cap and save it as its own spend limit. The setting is **Monthly spend limit**, on the Claude Console page platform.claude.com/spending/spend-limits, and the control beside it reads either **Adjust limit** or **Set limit**.